`is_error` is an optional field on a `tool_result` block in the Claude API. Set it to `true` in two cases: a client tool (one your code runs) failed, or the call Claude made was invalid. The block is sent in a `user` message, and its `tool_use_id` matches the `id` of the `tool_use` block it answers.

```json
{
  "type": "tool_result",
  "tool_use_id": "toolu_01A09q90qw90lq917835lq9",
  "content": "ConnectionError: the weather service API is not available (HTTP 500)",
  "is_error": true
}
```